A code reviewer at a ticketing startup is looking at a pull request that changes how the app talks to its database. The change touches how many connections are kept open and how long the app waits before giving up. She is unsure the settings are sensible, and the team's services are written in more than one language.

The `mongodb-connection` skill in the MongoDB (Self-Managed MCP) plugin addresses this. It optimizes MongoDB client connection configuration, covering pools, timeouts and patterns, for any supported driver language. Pools and timeouts are exactly the settings in her pull request, and the coverage of any supported driver language means the skill applies to each of her services whose driver is supported. The skill comes with the MongoDB (Self-Managed MCP) plugin, which is added from the Claude marketplace.